**Administering an organization from TypeScript: the releases of 2026-09-30**

An administrator who wanted usage and cost broken out per user, spend limits, Claude Enterprise analytics, or role-based access control (RBAC) groups and roles got Anthropic TypeScript SDK support on 2026-09-30. Plugins and Plugin Marketplaces arrived too, and a plugin's org-wide installation setting could be removed. These Admin API additions shipped in 0.130.0, which also moved the Organization API endpoints to general availability. An endpoint for listing spend limits was not in that version; it came in 0.131.0, which carried the same date.